A tabletop game master bot forgets the campaign between weekly sessions. The developer's workaround is to ask players to paste a recap of characters, quests, and loot at the start of every chat, and the recaps are often incomplete.

The memory tool on Claude Platform is meant for this gap, since it enables Claude to store information and consult it across conversations. With it, Claude can save that the party's ranger owes a debt to a ferryman in one session and look that detail up in the next. The memory tool launched in beta on September 29, 2025. On February 17, 2026, it stopped requiring a beta header, the request header that opts in to a beta feature. The developer adds the memory tool to the bot's requests and retires the pasted recaps.